At startup, a script in the sandbox of a subtitle-translation agent looks for a folder holding each film series' glossary of character names. On Amazon Bedrock the check finds no such folder, and the developer suspects that the saved glossary was lost.

The glossary is kept in a memory store, the beta feature of Claude Managed Agents that preserves information across sessions. On Amazon Bedrock, a store is not mounted as a directory in the sandbox. The agent reaches it through memory tools that the service runs, so a missing folder is expected and says nothing about the store's contents.

The developer should drop the folder check, along with any instruction that points the agent to a file path for its memories. Setup on Amazon Bedrock follows AWS's documentation, and memory store requests there use the `managed-agents-2026-04-01` beta header, not `agent-memory-2026-07-22`.